**Delivering output for a tool that has been withdrawn**

A build job started by an async tool call might finish after the application has withdrawn the build tool. The Claude Messages API still takes that call's late result, which is a result sent after the call first reported that it was running. The reverse also works: a custom tool introduced partway through the conversation is allowed to make async calls. Both behaviors come from mid-conversation tool changes, a beta feature whose blocks are `tool_removal` for withdrawing and `tool_addition` for defining.